Troubleshooting a member who cannot see the Security posture page in claude.ai comes down to a few questions. Does any of the member's roles grant **Owner**, **Primary owner**, **Owner access**, **Can manage**, or **Can view**? If a custom role is the source, is the member's role type **Custom**? Is the role held in this organization and not merely in its parent organization? Should all of those check out, the remaining condition is Security posture availability, as roles give access only when the feature is available to the organization.